To find out which version of the Java SDK for the Claude API is current, look it up on Maven Central. The quickstart pins 3.27.0 and sets its Maven compiler release to 25 through `maven.compiler.release`. The coordinates to look for, and to copy into a `pom.xml` dependency, are groupId `com.anthropic` and artifactId `anthropic-java`, written together as `com.anthropic:anthropic-java`.

```xml
<dependency>
  <groupId>com.anthropic</groupId>
  <artifactId>anthropic-java</artifactId>
  <version>3.27.0</version>
</dependency>
```